**Review comments on a request builder for message threads (JSON bodies)**

The pull request adds message threads (beta header `message-threads-2026-08-12`) to a Messages API client. A create request starts a thread with the full conversation, and a continue request sends only new messages. For the second turn, the builder emits these fields among others:

```json
{
  "system": "You review pull requests.",
  "thread": {"type": "continue"}
}
```

**Comment 1.** Two things here cause a 400 error: `previous_message_id` is missing, and `system` is present (`tools` would fail in the same way). These errors have no `error_code`, so the handler that switches on the code won't match them. Drop `system` and `tools` and send:

```json
"thread": {"type": "continue", "previous_message_id": "<previous id>"}
```

**Comment 2.** The draft fix stores the `id` of the create response and reuses it on every turn. Turn three would fail with a 400 `thread_already_continued` error, as each response `id` allows one continuation. Save the newest `id` after each turn. If the client never received the latest response, replay the full conversation in a new create request.

**Comment 3.** The builder rereads its configuration on each turn, so a deployment could change a fixed field in the middle of a thread. A fixed field is one whose value must match what was stored with the thread. A difference returns a 400 `thread_fingerprint_mismatch` error, and the message names the fields, so log it. Pin those values per thread, and start a new thread to change one.

**Comment 4.** The same builder feeds token counting and Message Batches, and neither accepts `thread`. A token counting request with it returns a 400 error, and a batch item with it ends with `invalid_request_error` in the batch results. Strip `thread` on both paths, and count tokens on the full conversation with `system` and `tools`.